**`helm upgrade` fails for sandboxes using gateway egress on an older install**

*Self-hosted Claude Managed Agents on Kubernetes, first installed on 0.15.0. Our sandbox values set `egress.mode: gateway`. What might be missing?*

For deployments first installed on 0.15.0 or earlier, every sandbox values file that sets `egress.mode: gateway` must name the server's two Services, or `helm upgrade` fails. The names depend on `earlierNames`, the server values setting that keeps the earlier object names. With `earlierNames: true`, add:

```yaml
egress:
  gateway:
    serverService: cma-onprem
    serverEgressService: cma-onprem-egress
```

With `earlierNames: false`, add this instead:

```yaml
egress:
  gateway:
    serverService: cma-server
    serverEgressService: cma-server-egress
```

Repeat the edit in each sandbox values file that uses gateway mode.